A 5-minute prompt cache plus keep-alive requests (`max_tokens: 0` resends of the unchanged prefix every 4 minutes) became only a little more costly as pauses increased. Anthropic's 20-issue triage tests on the Claude API gave these per-session means in USD:

| Pause schedule | Claude Fable 5.1 | Claude Fable 5.2 |
| --- | --- | --- |
| No pauses | $2.29 | $2.23 |
| 10% of turns paused | $2.36 | $2.29 |
| Every turn paused 6 minutes | $2.62 | $2.50 |